A backend developer at a bank's innovation lab gets answers from Claude in the Code tab without trouble. Whenever the session tries to fetch a web page or connect to a remote MCP server, it fails. She suspects her plugin, but the network setup is the place to look.

In Claude Desktop on 3P, the agent (the Claude Code engine behind the session) makes its own web fetches and MCP connections in Code sessions. It receives one proxy, the one resolved for the inference endpoint. Two causes fit her symptom. That proxy may not carry web fetch or MCP traffic. Or the answer for the inference endpoint was `DIRECT`, which leaves the agent with no proxy at all.

To tell them apart, she checks `main.log` for a line such as `Resolved system proxy for Code sessions: http://proxy.example.com:8080`, which names the proxy handed to the agent.